AI Fluency for Small Business is an Anthropic course on which PayPal is a partner. The course helps small business staff build practical collaboration skills. It is meant for people in a range of roles, whether they work in customer interactions, back-office management, supply chain operations, or leadership.